**Q: If I ask Claude to compare destinations for a trip, what do I actually get back? I'm new to this and picturing a short paragraph per city.**

Expect much more than paragraphs. When you ask the Claude app for a destination comparison spreadsheet, it researches each place and produces a multi-sheet spreadsheet file, meaning one file with several tabs. The file contains visual comparisons, detailed ratings across 10+ dimensions, cost breakdowns and direct links to tourism resources. It comes formatted, with design elements meant to make the decision clear. You can compare how the cities rate, check what each would cost, and click through to tourism sites to read further.